**My app writes its own conversation summaries. Can I keep Claude's thinking in the recent turns after the summary?**

Not if you want that thinking to stay valid. On Claude models with preserved thinking, such as Claude Fable 5.1, the API runs a prefix check: it compares each thinking block you send back with the conversation that produced it. A summary written by your code takes the place of the messages that the thinking came after, so the blocks in the turns you kept fail the check.

The check does accept the swap when the Claude API wrote the summary. Use compaction for that, which is in beta behind the `compact-2026-09-04` header, and request it with `compaction={"type": "summarize"}`. The kept thinking can then stay valid, provided the other conditions hold, such as unchanged `system` and `tools`.